**Q: For RAG with Claude and MongoDB, I assumed the retrieved articles have to go in the system prompt. Is that how the cookbook does it?**

The cookbook puts them in the user message, together with the query. The Claude Cookbook tutorial "How to build a RAG system using Claude and MongoDB" (March 2024) makes this call with the `anthropic` Python client:

```python
response = client.messages.create(
    model="claude-opus-5-5",
    max_tokens=1024,
    system="You are Venture Captital Tech Analyst with access to some tech company articles and information. You use the information you are given to provide advice.",
    messages=[
        {
            "role": "user",
            "content": "Answer this user query: "
            + query
            + " with the following context: "
            + search_result,
        }
    ],
)
```

Here `search_result` is the string compiled from the MongoDB vector search results. The `system` parameter holds only the role description, and `max_tokens=1024` caps the length of the response.